A translation agency's internal dashboard should show project managers a dollar figure before they submit a long document to Claude. The developer, working in TypeScript, needs to turn the request's size into money.

On the Claude API the estimate is the input token count multiplied by the per-token input price. `client.messages.countTokens` supplies the count before sending. For `claude-opus-5-6` the input price is $4 per 1M tokens, which is 0.000004 dollars per token:

```typescript
const countResponse = await client.messages.countTokens({
  model: "claude-opus-5-6",
  messages: messages,
  system: system,
});

const estimatedInputCost = countResponse.input_tokens * 0.000004; // $4/1M tokens
console.log(`Estimated input cost: $${estimatedInputCost.toFixed(4)}`);
```

A count of 25,000 tokens prints `Estimated input cost: $0.1000`, since `toFixed(4)` keeps four decimal places. The multiplier is the `claude-opus-5-6` rate, and the figure covers input cost only.